Media uploads, export URLs and team libraries each have tools named for them when Claude works with the motion design platform Jitter. Uploads are covered by two names, `create_media_upload` and `complete_media_upload`, while `get_export_url` is the one that refers to export. For team libraries, the names are `listTeamLibraryTokens` and `manageTeamLibrary`. All five belong to the Jitter connector listed in the Claude marketplace.